Programmatic tool calling, in which an agent processes tool results in a code-execution sandbox and passes only the final output into context, reduced token usage by roughly 37% in Anthropic's testing. That figure applies to complex multi-step workflows. Anthropic reported it on April 22, 2026, in its post "Building agents that reach production systems with MCP," where the technique appears as a pattern for context-efficient Model Context Protocol (MCP) clients.